A content editor at a travel publisher keeps her site's articles in Contentful and does much of her drafting in Claude. She wonders whether the two can be connected so she stops copying text back and forth.

The Claude marketplace has a plugin for this, called Contentful MCP, listed at claude.com/marketplace/plugins/contentful-mcp. Its tagline is "Manage your content from Claude." The listing page has an Add to Claude link, which opens in a new tab.

The listing describes the Contentful Remote MCP App, which makes Contentful spaces accessible to AI agents for content management operations. It also states a requirement: the app must be installed in a Contentful environment before the Remote MCP server can be used within that environment.